**Decision guide: is a process ready for its next stage?**

In Anthropic's guide "The AI Investment Firm", firms hand work to Claude in stages, and each process advances on evidence. The questions below apply that rule.

**Have the evals met the owner's standard?** Evals are evaluations of the agent's work. A process moves to the next stage once they indicate that the work has met the standard set by the owner.

**Is the process at the "Team workflows" level?** Here the team's expertise has been written as skills and plugins that everyone runs. Moving up calls for three steps by the firm: connecting Claude to the team's systems, recording baselines, and building evals from the team's real work.

**Is it at the "Department KPIs" level?** At this level a department has rebuilt the workflow as a plugin or managed agent tied to a KPI (key performance indicator), with Claude doing the work and a person checking it. Eval results that meet the owner's standard are one condition for moving up. The other is governance that covers who publishes skills, what data each workflow reaches, and who owns the results.

**Will governance keep being supported?** The guide says that firms need to establish governance on those three points and that the investment continues for the life of the program.

**Who signs off?** Every example in the guide assumes that a person reviews and approves the work before it goes to a client, gets filed, or is acted on.